`max_tokens`, `tool_use` and `pause_turn` each pair a `stop_reason` (the Claude API field that states why generation ended) with a next step. For `max_tokens`, the response hit its limit, so raise `max_tokens` or use streaming. For `tool_use`, Claude wants to call a tool, so execute that tool and continue. For `pause_turn`, which shows up in agentic flows, the model paused and the turn can be resumed.